**Q: What should my FHIR API send back in the body when someone asks for a patient who doesn't exist?**

Send an OperationOutcome. According to the resource examples reference in the `fhir-developer` skill of Anthropic's Claude for Healthcare plugin, this R4 resource is used for all error responses. It contains an `issue` array, and the entries have a `severity`, a `code` and a `diagnostics` message. The reference's own example covers your case of a missing resource, pairing severity `error` with code `not-found`:

```json
{
  "resourceType": "OperationOutcome",
  "issue": [{
    "severity": "error",
    "code": "not-found",
    "diagnostics": "Patient/999 not found"
  }]
}
```